An economy designer on a fantasy role-playing game has a spreadsheet of things to sell: swords, gems in three pack sizes, a starter set, activation keys, and different prices for different countries. All of it has to become something players can buy. The `catalog-design` skill in the Xsolla AI Toolkit, a Claude marketplace plugin, configures the Xsolla catalog for a game and wires the full sell-side flow. It covers virtual items, virtual currency and its packages, bundles, game key packages, item groups and regional pricing. Those categories line up with the spreadsheet: swords are virtual items, gems are virtual currency sold in packages, the starter set is a bundle, the keys form game key packages, and the per-country prices fall under regional pricing.